**Q: Can I make Anthropic delete my personal data from Claude's training set? I thought a deletion request was always guaranteed to work.**

You can ask, but it isn't a guarantee. Anthropic's Privacy Policy explains your rights over your personal data, including in relation to training activities. Those rights include requesting a copy of your personal data, objecting to Anthropic's processing of it, and requesting that it be deleted.

Anthropic says it makes every effort to respond to such requests, while cautioning that these rights are limited and that acting on requests about the training dataset is a complex process. The Privacy Policy also does not apply where Anthropic processes your data as a data processor for a commercial customer; in that case, check that customer's policies.